Bar prep in the law-student plugin of Anthropic's claude-for-legal repository is aimed at the student's weak subjects. The plugin takes those subjects from the student's profile, the file at `~/.claude/plugins/config/claude-for-legal/law-student/CLAUDE.md`. Its README says of the weak subjects, "It will keep coming back to them." Bar prep questions, in MBE or essay form, are requested with `/law-student:bar-prep-questions [subject]`.